The **Read-only** choice in a Claude Tag bundle appears in two spots, depending on whether the GitHub repository is new to the bundle. When adding one, open the bundle from the **Bundles** tab, click **Add** under **What's in it**, choose **Repository**, select the repository, pick **Read-only** in the menu beside it, and click **Add**. For a repository the bundle already holds, open the **⋮** menu on its row and select **Read-only**. An Owner or Claude Tag admin makes the change.